**Parsing domain lists and the token number in a Managed Agents `web_fetch` config**

Code that reads a `web_fetch` config from the beta Claude API response of `POST /v1/agents` (header value `managed-agents-2026-04-01`) should be ready for three fields that may be missing entirely. Two are lists of domain strings, one for allowed domains and one for blocked domains. The third is a content token number in int32 format, which can also be null when present. In the Managed Agents agent object their names are `allowed_domains`, `blocked_domains` and `max_content_tokens`.